The Internal use only terms, the Commercial Terms of Service, and the Service Specific Terms are examples of the agreements with Anthropic that govern one particular beta. That beta is the offering in which customer-owned storage, a bucket in the customer's cloud account, holds workspace data. Its name is Enterprise Frontier Safeguards, shortened to EFS.